The Lens Studio extension for Claude, which helps build, debug, and generate Lenses for Snapchat and Spectacles, has one condition that must be met ahead of installation. Lens Studio 5.15 or later has to be launched first. Its Claude marketplace listing marks this as important and gives the reason: the extension needs an active Lens Studio session in order to connect properly.